**Keeping control over what Claude changes in your mailbox**

To sign off personally on every sent message, move to Trash, or spam marking, review three places before you request the change: the message box's **Permission mode**, the **Tool permissions** for Gmail, and the approval mode on any scheduled task that uses Gmail. Searching and reading work differently. By default they happen with no approval prompt as soon as Claude's Gmail connector is connected.